**Q: I just need Claude Code to look things up in one of our systems while it works. Do I need a channel?**

A standard MCP server is the better match. With one, Claude queries the server during a task or subscribes to its events, so it suits giving Claude Code on-demand access to read or query a system.

Channels (a research preview) address a different need. A channel is also an MCP server, but it pushes messages from non-Claude sources into your running local session so that Claude can react while you're away from the terminal. Listing a server in `.mcp.json` isn't enough to push channel messages, because you enable channels for each session with `--channels`.